**How do I pull the results out of a Go response after Claude runs code?**

*I added code execution to my Claude API request in Go. The response is a list of content blocks, and I can't tell which ones hold the run.*

Loop over `response.Content` and type-switch on `block.AsAny()`, which gives you each block's concrete variant. In the Anthropic Go SDK, three cases matter for code execution. `anthropic.ServerToolUseBlock` is the call to the server-executed tool, while `anthropic.BashCodeExecutionToolResultBlock` and `anthropic.CodeExecutionToolResultBlock` are the two forms a result can take.

```go
for _, block := range response.Content {
    switch b := block.AsAny().(type) {
    case anthropic.ServerToolUseBlock:
        fmt.Println("tool:", b.Name)
    case anthropic.BashCodeExecutionToolResultBlock:
        fmt.Println("bash result:", b.Content.Type)
    case anthropic.CodeExecutionToolResultBlock:
        fmt.Println("result:", b.Content.Type)
    }
}
```

Check `b.Content.Type` on a result block before you read its output fields.